**Stale or blank values in a report**

Usage grouped under an outdated value, or under no value, has a short list of likely reasons on Claude Platform. A recent edit may not have reached the report yet, so look again later. Failing that, ask whether the usage predates the tag, whether it belongs to no project, and whether the project went through an upgrade. These checks apply to project tags, the beta feature with header `ce-project-tags-2026-10-09` in the Admin API.